Most of Lamar Hernandez's open-source work lands in other people's projects. He patches documentation here, fixes a crash there, and rarely starts anything himself. He is curious whether steady work of that kind is recognized by Anthropic's offer for open-source developers.

The Claude for Open Source Program, which provides 6 months of free Claude Max 20x, has a category for him called active contributors. It covers people who have authored 100 or more pull requests merged into repos they don't own in the last 12 months.

Three details decide whether Lamar fits. The pull requests must be merged, so open or closed-unmerged ones don't add to the count. They must target repositories he doesn't own. And they must fall within the last 12 months. If his tally under those conditions reaches 100, he is invited to apply.